**Q: Am I right that I can just open the study profile for the claude-for-legal law-student plugin and edit it by hand, without redoing setup?**

Yes, direct editing is one of three ways to change it. The study profile in Anthropic's law-student plugin is this file:

```
~/.claude/plugins/config/claude-for-legal/law-student/CLAUDE.md
```

You can edit the file directly, re-run setup, or tell a skill to record a new position. The plugin's README says the profile isn't static and improves as you use the plugin. Skills help by telling you when an output used a default that you should tune, which shows you what is worth changing.